**Q: How do I find out which commands and output styles are available to my Python agent?**

Ask the client. `ClaudeSDKClient`, the Python Agent SDK (`claude-agent-sdk`) class that maintains a conversation session, has an async `get_server_info()` method with no parameters. It hands back the server's initialization info, and the available commands and output styles are part of that. The return type is `dict[str, Any] | None`, so check for `None` before using the value:

```python
import asyncio
from claude_agent_sdk import ClaudeSDKClient


async def main():
    async with ClaudeSDKClient() as client:
        info = await client.get_server_info()
        if info is not None:
            print(info)


asyncio.run(main())
```